# The Bash Sandbox and Git Worktrees in Claude Code 2.1.323

Claude Code can run Bash commands inside a sandbox that limits where they may write. Version 2.1.323 narrowed those limits in several places.

**Symlinked grants.** On macOS, Linux and WSL, the sandbox was changed to ignore write access granted through a symlink in a writable folder when that symlink leads elsewhere or to a missing path. The remedy is to grant the real path instead of the link.

**Worktree commands.** On macOS and Linux, three git subcommands now fail read-only in the sandbox: `git worktree add`, `git worktree move` and `git worktree remove`. Commits fail the same way in any worktree that the session wasn't started in or given. A worktree located inside the project is no exception.

**GitLab configuration.** Two forms of the `glab` command also fail read-only inside the Bash sandbox: `glab config set` when it has neither `--global` nor `--host`, and `glab config edit --local`. Both have to be run outside the sandbox.

**Unusual checkouts.** Separately from the sandbox rules, worktree creation in 2.1.323 refuses checkouts whose `.git` folders are links or hold hard links. Layouts made by git-new-workdir and copies made with `cp -al` are the changelog's examples, and a plain clone is the recommended replacement.

**Broken sandbox settings.** The release also changed what happens at launch. When a file passed with `--settings` isn't valid JSON and has a `sandbox` key, start-up stops. This applies whatever the key says, including when it turns the sandbox off.

The platform lists differ: the symlink rule names macOS, Linux and WSL, while the worktree command rule names macOS and Linux.